**One of our EFS-approved customers wants to build a product on our service and sell Claude access to their clients. Do those clients inherit the coverage?**

They don't. When you offer Enterprise Frontier Safeguards (EFS), the Anthropic feature that puts safety data in a bucket held by you or your customer, it reaches your own eligible customers and stops there. If a customer of yours serves Claude to customers of their own, those downstream customers can't get EFS through you.

Your customer's approved status doesn't pass along to the clients they sell to. Tell them so before they describe their product as covered by your EFS arrangement. Offering EFS for customer traffic is in beta, and your company needs Anthropic's approval to offer it.